`getMachiningTime`, the Fusion call for machining time, ignores the tool-change time it is given, according to the quote-build skill in the Claude for Manufacturing plugin. The skill's CAM path therefore reads machining time per operation and adds tool changes itself, as the Plant context's `Tool change min` × the operation's tool-change count. Times that cover roughing alone are labelled rough-only. Where the CAM setup does not cut a finish pass, the feature path, which calculates time from cutting data, adds that pass and labels it accordingly.